**Practice problems on Claude API prompt caching, with solutions**

Prompt caching reuses a prefix, the exact bytes of a prompt up to a `cache_control` marker.

**1.** A Python service sends a stable system prompt and passes `tools=build_tools(user)`, where the set varies by user. How much is shared between two users with different tools?

*Solution.* Nothing. Tools render at position 0, so the prefixes diverge before the system prompt begins.

**2.** A prompt embeds `json.dumps(settings)` and a list built by looping over a Python `set`. The data never changes. Is the prefix safe?

*Solution.* No. Without `sort_keys=True`, and with `set` iteration, serialization is non-deterministic and the bytes can differ between requests.

**3.** A 3K-token prompt is sent to Claude Opus 5, Opus 4.8, Opus 4.6, Sonnet 4.6 and Haiku 4.5. Where does it cache?

*Solution.* It caches on Claude Opus 5 (minimum 512 tokens), Opus 4.8 and Sonnet 4.6 (1024). It silently fails to cache on Opus 4.6 and Haiku 4.5 (4096). Minimums do not fall steadily from one generation to the next.

**4.** The same workload moves to Amazon Bedrock. Do the minimums still apply?

*Solution.* They apply on every platform where the model is available. Anthropic's docs nevertheless send Bedrock users to AWS's prompt caching documentation for per-model minimums, failure behavior and usage-field names.

**5.** On a model whose cache reads cost about 0.1× base input, how many requests does each cache lifetime (TTL) need to break even?

*Solution.* The 5-minute TTL needs two: 1.25× + 0.1× = 1.35×, compared with 2× uncached. The 1-hour TTL needs at least three: 2× + 0.2× = 2.2×, compared with 3×. Read prices differ by model, and cheaper reads move these points proportionally.